Avoiding silent auth conflicts is one of the setup subjects that Anthropic lists for developers starting with Claude Code on Vertex AI, Google Cloud's platform. Alongside it are the differences between two authentication methods, OAuth and API keys, and the behavior of environment variables from one session to another. All three are covered in a technical webinar available on demand at claude.com, called "Ship Code Faster with Claude Code on Vertex AI".